`block.AsAny().(type)` is the type switch used in the Claude Go SDK to pick out the `anthropic.TextBlock` that contains the JSON from a raw-schema structured outputs request, where Claude's response follows a JSON schema sent with the request. It runs inside a loop over `message.Content`, with `message` returned by `client.Messages.New`. The block's `Text` is decoded by `json.Unmarshal` into a struct whose `json` tags match the schema's property names.

```go
type ContactInfo struct {
	Name          string `json:"name"`
	Email         string `json:"email"`
	PlanInterest  string `json:"plan_interest"`
	DemoRequested bool   `json:"demo_requested"`
}

for _, block := range message.Content {
	switch variant := block.AsAny().(type) {
	case anthropic.TextBlock:
		var contact ContactInfo
		json.Unmarshal([]byte(variant.Text), &contact)
		fmt.Printf("%#v\n", contact)
	}
}
```